**What happens to a tool if I drop its `configs` entry from the toolset I send?**

The entry is gone. Claude Managed Agents on Amazon Bedrock (beta) doesn't retain per-tool `configs` entries (`Configs` in C# and Go) that are missing from the toolset you send. With nothing specific to it, the tool follows the toolset's own settings.

That covers more than the permission policy: it also decides whether the tool is enabled. If the omitted entry was the thing disabling the tool, the tool can become enabled. So whenever you update an agent, whose `tools` the update replaces, resend every entry whose effect you still want.